Most deliverables from the Claude for Manufacturing plugin are handed over in the conversation, but two pages are instead published and then updated in place. Their home is the user's own Claude artifact store, which the plugin's style guide describes as neither Microsoft 365 nor a system of record. Being live does not exempt them from any of the house style rules in `shared/artifact-style.md`. These two pages are the Operations dashboard and the Quality Register, and `live-dashboard.md` governs how they are published.